Thirteen tools come with the Claude marketplace plugin that queries business data through shared metric definitions. Three have "feedback" in their names: `report_feedback`, `resolve_feedback` and `show_feedback`. Two end in "model": `create_model` and `edit_model`. The remaining eight are `delete`, `get_identity`, `inspect`, `list_resources`, `query`, `save_memory`, `search` and `show_session`. The plugin that provides this set is Motley AI.